**The `prompt` input of the Claude Code GitHub Action**

In the Claude Code GitHub Action (`anthropics/claude-code-action@v1`), the `prompt` input supplies the request that Claude runs in a workflow. It accepts two kinds of value. One is plain text, such as an instruction to summarize commits. The other is a skill invocation, written as a slash command: `/skill-name` for a skill in the repository's `.claude/skills/` directory, or `/plugin-name:skill-name` for a skill packaged in a plugin.

```yaml
- uses: anthropics/claude-code-action@v1
  with:
    anthropic_api_key: ${{ secrets.ANTHROPIC_API_KEY }}
    prompt: "/skill-name"
```